**Which Secret is wrong when a tunnel pod won't start?**

*A teammate tidied up Secrets in the cluster, and now new pods for our Claude Enterprise MCP tunnel on Helm don't start. How do I tell which one broke?*

The new pod's status narrows it down.

With `CreateContainerConfigError`, look at the Helm value `tunnel.connectTokenSecret`. It must name a Secret, and that Secret must contain a key called `connect-token`.

With `Init:0/1`, look at the Secret for the server certificate. If that Secret is gone, or if one of its keys is missing, you have two remedies: run setup again, or create `tunnel-tls` again.

Don't postpone it. During a stalled rollout, the old pods serve only until they restart.